Access Transparency, the Claude Platform capability that records human views of an organization's content by Anthropic personnel, does not cover anything that zero data retention (ZDR) does not cover. Examples of APIs, features and products excluded on this basis are the Files API, the Message Batches API and Anthropic-hosted stateful applications. The feature eligibility table in Anthropic's data retention guide marks which APIs and features are ZDR eligible.